Code that was developed and validated against Claude responses without any reasoning may need to keep running the same way for a while. Until it has been retested, turning off thinking in its Messages API calls is a reasonable choice, provided the model supports it, as Claude Sonnet 5.5 does. The other valid reason depends on a measurement: a brief task has already been dropped to `low` effort, timed, and found to be slower than needed.